Stereo audio in Zoom RTMS is available only when the codec is `OPUS`, which is value 4 in the `MEDIA_PAYLOAD_TYPE` codec enum. The stereo setting is channel value 2, `STEREO`, and the default is channel value 1, `MONO`. The Zoom plugin's `rtms` skill in the anthropics/knowledge-work-plugins repository gives these two values, with the OPUS warning, under the enum `AUDIO_CHANNEL`.